A developer at a manufacturing group tries to push a maintenance-checklist helper into the collection that engineering already uses. The same archive uploads without trouble elsewhere, but this destination answers `400`.

With the Plugins API for Claude Enterprise organizations, the destination can be the cause. `POST /v1/organizations/plugins` returns `400` in two marketplace-related cases: the marketplace is synchronized from Git, or it already contains 1,000 plugins.

In his case, engineering's marketplace is synchronized from a Git repository, so it does not take uploads through this endpoint. He can make the change in the repository, or he can send the upload to another marketplace by passing the ID of an organization-owned `manual` one as `marketplace_id`. Had the marketplace been full at 1,000 plugins, uploading to another `manual` marketplace would be the way forward.